**Q: I finished coding the C# MCP client. How do I tell it which server to use when I start it?**

Give the server's path after `--` in the `dotnet run` command. The client from the C# Model Context Protocol (MCP) tutorial accepts three kinds of server:

```bash
dotnet run -- path/to/server.csproj # dotnet server
dotnet run -- path/to/server.py # python server
dotnet run -- path/to/server.js # node server
```

If you built the weather server in the MCP server quickstart, the command might look like this:

```bash
dotnet run -- path/to/QuickstartWeatherServer
```

That form works because the client accepts an existing directory as well as a `.csproj` file. Pass exactly one path. For .NET servers, the client launches `dotnet run --project` with the `--no-build` flag.